Testing a real estate agency's iOS app, Tomasz notices that a video walkthrough misbehaves when an agent takes a call mid-meeting or switches to another app. He wonders whether this is a known weak spot or something odd about his phone.

It is a known one. The Zoom plugin's Meeting SDK iOS lifecycle guide, in the partner-built plugin in anthropics/knowledge-work-plugins, lists app lifecycle interruption among its failure domains for a Zoom Meeting SDK iOS app. The interruptions it names are phone calls, audio route changes and backgrounding.

The guide also gives this problem a place in the build. Step five of its core sequence is background/foreground transitions and interruption recovery, between in-meeting event wiring and leave/end and cleanup. Tomasz can test all three interruptions and point the developers to that step.